A sports statistics app shows fans whatever Claude writes while slow season queries run. Its renderer prints only `text` blocks, and some responses appear to contain nothing: an empty block, then a tool call.

The queries are async tool calls on the Claude API, which report `running` and finish later, and Claude can use the `wait` tool while they run. What Claude writes doesn't always come back as `text`. On some models, words written ahead of a tool call can be returned as a `thinking` block, and a call to `wait` counts as a tool call here. At the default `thinking.display` on those models, that block is empty.

Reading `text` blocks alone can therefore miss Claude's remarks. For reports that fans must see, the app gives Claude a tool that sends the user a message.